**Change request review: moving a workspace to a new Case bucket**

*Request.* Repoint a workspace that uses Enterprise Frontier Safeguards (beta) from its Amazon S3 Case bucket to another bucket tonight. The Case bucket holds Safety Cases, which are Anthropic's requests to investigate a set of messages. The requester notes that one case, `rvc_01Hq3Zt8KpWv5NcR2yLbXs7D`, remains open, "but the response was uploaded this morning."

*Decision.* Deferred, for three reasons.

1. **An upload doesn't complete the sequence.** If a workspace's Case bucket or safety data bucket is changed or removed too early, Anthropic might never read the response file. Respond to every open case, wait for each one to close, and change the bucket last.
2. **Nobody has confirmed that the upload is valid.** Anthropic sends no error for an invalid response file, so the check falls to the reviewing team. Start with the location: the object must be `review-responses/rvc_01Hq3Zt8KpWv5NcR2yLbXs7D.json`, and its `case_id` field must repeat that same `rvc_` ID. In Google Cloud Storage the path is `<organization ID>/review-responses/<case_id>.json`.
3. **A notice arrived this afternoon.** It is a Safety Notice of kind `response_requested`, saying that Anthropic found no valid response to the case in `case_ids` and asking for the file before `respond_by`. Its text allows the notice to be ignored if a valid response file was written in the last hour. This upload is many hours old, so that exception doesn't apply.

*Action.* Check the file against every validity rule and replace it if it fails. Replacement remains possible until Anthropic reads a valid response. The first valid one that it reads counts and is final, so confirm the determination before uploading again. Resubmit this request when the case's `status.type` is `closed`.